**I thought each Claude Managed Agents session starts from zero, so I re-upload a notes file every time. Is there something built for this?**

There is: a memory store. Sessions take attachments called resources, and these come in three kinds: files, GitHub repositories and memory stores. A resource with `type: "memory_store"` is the kind that provides persistent memory across sessions, which is the job your notes file is imitating. One session can have up to 8 of them. Files (up to 999 per session) and repositories remain the way to hand the agent inputs. If your environment is `self_hosted` instead of `cloud`, be aware that memory stores, like file and repository mounting, behave differently there.